**Handing work over to a new session**

An agent on Claude Sonnet 5.5 finishes a research conversation, and the application wants to continue in a separate one with different opening messages. The earlier thinking blocks cannot come along, so the new session opens with a summary of the work. Only a branch that resends the original history without change up to the fork retains the reasoning. This limit comes from preserved thinking, under which the Claude API accepts a thinking block only against the conversation that produced it.